**Briefing: the top 5 errors listed by the dcf-model skill**

Anthropic's financial-services repository contains the dcf-model skill, a set of instructions that Claude follows to build discounted cash flow (DCF) models for equity valuation in Excel. The skill condenses its catalog of mistakes into five errors, each paired with a remedy.

1. **Formula row references off.** All row positions are to be defined before formulas are written.
2. **Missing cell comments.** Comments go in as cells are created, not at the end.
3. **Simplified sensitivity tables.** All cells are populated with full DCF recalculation formulas in place of approximations.
4. **Scenario block references wrong.** IF formulas have to pull from the correct Bear/Base/Bull blocks.
5. **No borders.** Professional section borders give the model a client-ready appearance.

On the third item, the standard applies cell by cell. A sensitivity table is a grid of results for different pairs of assumptions, and each cell's formula must rerun the whole DCF for its own combination. An approximation fails that test, as does a placeholder note, and the skill counts empty cells as an incomplete deliverable.

The fifth item concerns readability. Borders belong around every major section, because a workbook lacking them has no section delineation, is hard to navigate and cannot be handed to a client.

One formatting rule sits outside the top five but affects every review. The skill's font colors are blue for all hardcoded inputs, black for all formulas and green for sheet links. Three habits violate it: setting all text in black, relying on fill colors alone, and mixing up blue and black cells. Any of them leaves inputs indistinguishable from formulas, makes auditing impossible and breaks the requirements of the xlsx skill, which dcf-model uses for spreadsheet operations.